**Exposing hours-long or many-item operations over MCP**

A model training job, a CI pipeline or a batch data processing run can last minutes or hours. A bulk import or mass update works through a large number of items, and knowing how much is done matters before the end. A Model Context Protocol (MCP) server offering either kind of work can return a durable task handle and report partial progress through status messages while the client polls. The extension built for this is MCP Tasks.